**Q: The plugin report gives me org-wide rows, which is nice, but I'd like to see who is using what. Can it break down per person?**

It can. Add `group_by[]` to the Claude API's Get Plugin Usage request:

```
GET /v1/organizations/analytics/plugins?date=2026-03-02&group_by[]=user_id
```

The supported dimensions are `user_id` (per member), `rbac_group_id` (per RBAC group) and `product` (per product surface). An unsupported dimension returns 400, and the parameter accepts at most 100 entries. Each grouped row carries the requested dimension values as additional fields. Grouped results paginate like ungrouped ones, through the `next_page` cursor. Rows grouped by `rbac_group_id` can overlap and sum above organization-level totals.